**How to bring sandboxes back online after restoring self-hosted Claude Managed Agents on Kubernetes**

A database restore of self-hosted Claude Managed Agents replaces the deployment's database with a backup and starts the release that the backup came from, called the old release. By this stage the old server is running without its sandboxes and you have corrected the restored records. What remains is to start the sandboxes and prove that they work.

1. Confirm that you have copied out every `/workspace` file you want from sessions created since the backup. Starting the sandboxes erases those files permanently, and having idle cleanup turned off does not protect them.

2. Start any workers that you stopped before the restore.

3. Change to the top directory of the old release's archive and deploy the sandbox chart. This deployment restarts the dispatcher.

   ```bash
   helm upgrade cma kubernetes/chart --namespace cma -f cma-values.yaml --wait
   ```

   One run covers one environment. Repeat the command for every environment, substituting that environment's Helm release name (`cma` above), its namespace, and its sandbox values file (`cma-values.yaml` above).

4. Start a session and ask the agent to run a command. When the command runs, you can start your clients again. When it doesn't, leave the clients stopped and troubleshoot the deployment.

5. Deal with the settings that you changed for the restore. Check when it is safe to turn idle cleanup back on. If you paused scheduled deployments, ask the people who created them to unpause whichever ones they still want.